**Which identifier turns on unthreaded sending in your SDK?**

To make the SDK thread helper drop `thread` for a conversation the Claude API might be unable to store (message threads, beta), set one option at creation. Ruby passes the symbol `:continue_unthreaded` to `unsupported_request_behavior`. PHP and TypeScript give `continue_unthreaded` to `unsupportedRequestBehavior`, while Java gives that same option `CONTINUE_UNTHREADED`. In C# the value `ContinueUnthreaded` belongs to `UnsupportedRequestBehavior`, and Go fills an option of that name with `BetaMessageThreadUnsupportedRequestBehaviorContinueUnthreaded`.